# How to check a Zoom UI Toolkit setup before debugging it

These steps follow the first three checks of the UI Toolkit preflight runbook in the partner-built Zoom plugin of anthropics/knowledge-work-plugins. The Zoom UI Toolkit is a low-code, prebuilt UI for Zoom's Video SDK.

**Step 1: Find out where the token comes from.** Using the prebuilt UI does not remove the need for a Video SDK JWT (JSON Web Token). Generate that JWT on the server only, and never expose the SDK secret on the client side.

**Step 2: Inspect the basic config.** Three values must be present: `videoSDKJWT`, `sessionName` and `userName`. Once they are confirmed, compare the features that are enabled with the UI behavior that you expect to see.

**Step 3: Validate peer dependencies.** Look at the peer dependencies of the package that you actually installed. The runbook singles out a React version mismatch as a common problem, so check the React version here.

**Step 4: Handle server-side rendering.** If the app runs on an SSR (server-side rendering) framework, load the toolkit client-side, and clean it up when the component unmounts.

Steps 1 and 4 put different work in different places. JWT generation belongs on the server in every case, because the SDK secret must stay off the client. The toolkit, in an SSR framework, is loaded on the client.